**The Authorization header on List Code Artifacts**

`Authorization: Bearer $ANTHROPIC_COMPLIANCE_API_KEY` is the header that authenticates Anthropic's example call to `GET /v1/compliance/apps/code/artifacts`, the List Code Artifacts endpoint of the Claude Compliance API. The header value is the word `Bearer` followed by the Compliance API key, which comes from the `ANTHROPIC_COMPLIANCE_API_KEY` environment variable instead of being typed into the command.

```bash
curl https://api.anthropic.com/v1/compliance/apps/code/artifacts \
    -H 'anthropic-version: 2026-10-21' \
    -H "Authorization: Bearer $ANTHROPIC_COMPLIANCE_API_KEY"
```